Designing a database table for a zombie-survival text game, a developer asks what to record about each Claude Fable 5.2 turn now that a backup model may take over after a decline.

A Claude API request that uses the beta `fallbacks` parameter (header `anthropic-beta: server-side-fallback-2026-07-01`) reports its outcome in four places. `.model` names the model that produced the message. `.stop_reason` is `"refusal"` if the whole chain refused. Blocks of type `fallback` in `.content` mark the switch points. Entries of type `fallback_message` in `.usage.iterations` are the served-by signal, which also covers sticky turns, the turns that carry no `fallback` block.

With the JSON from curl held in `$response`:

```bash
echo "$response" | jq -r '.model'
echo "$response" | jq -r '.stop_reason'
echo "$response" | jq '.content[] | select(.type == "fallback")'
echo "$response" | jq '[.usage.iterations[]? | select(.type == "fallback_message")] | length'
```